An `.exe` or `.jar` file on an SSH host or in a WSL Code session can't be downloaded through Claude Desktop. The app checks the extension against a fixed list of types that an operating system can run or act on when opened, and that refusal holds whether `remoteFileDownloads` is `limited` or `all`. The list omits scripts such as `.py` and `.sh`. A user who needs a `.js`, `.ps1`, or `.bat` script needs two things: Claude Desktop 19.28495.1 or later, and the key set to `all`.